**Claude Code** is the name of a workspace that Anthropic adds to a Claude Platform organization on its own. Creation is triggered when the first member signs in to Claude Code with a Claude Console account. That member is added to the workspace, as is every member who signs in later, and Claude Code mints a per-user API key there at sign-in. The Console offers no way to create keys in this workspace manually.